# Specification: an activity panel for a Claude Managed Agents session

**Purpose.** The panel lets an operator see which agents in a multiagent session are active and open any one of them. It depends on session threads, a beta feature that needs the header `managed-agents-2026-04-01`. Beta status applies on the Claude API, Amazon Bedrock, Claude Platform on AWS and Claude Models on Google Cloud (Anthropic managed).

**Rows are threads, not agents.** Every agent works in a session thread of its own, but the primary thread's agent can call several copies of one subagent, so several threads may share one `agent`. Rows are therefore keyed by thread ID. The Python SDK supplies them:

```python
for thread in client.beta.sessions.threads.list(session.id):
    agent = thread.agent
    label = agent.type if agent.type == "advisor" else agent.name
    print(thread.id, label, thread.status, thread.workflow_run_id)
```

The result includes the primary thread. Advisor threads are labeled by type and the rest by name.

**Workflow badge.** Workflow runs create session threads too. A row gets the badge when `workflow_run_id` has a value; the field is `None` in Python on all threads outside a run.

**Status filter.** With no filter, the request returns threads of every status. The "running or idle" toggle appends `?statuses[]=running&statuses[]=idle`, repeating `statuses[]` once per status.

**Two views.** The overview pane follows `/v1/sessions/{session_id}/events/stream`, the primary thread. It condenses activity from all threads, showing when subagents begin and finish and surfacing blocking events such as tool permission requests. It omits the rest of a subagent's activity, so selecting a row must switch to that agent's session thread.